Two finished blocks and one half-written block come back before a Claude turn pauses. When the application continues the turn, the model sees that earlier output, and it is billed as input. The half-written block is counted toward `input_tokens`. If prompt caching is on and a cache breakpoint covers the two finished blocks, they are counted as cache writes or cache reads. This is how usage is counted on a resuming request in Resumable Messages, a beta feature of the Claude API.